Eighteen months of transactions tell a gift shop owner little at a glance, and she wants to know how the numbers get boiled down before any advice is given. The retail boutique example of the content-strategy skill, in Anthropic's Small Business plugin, puts a data summary ahead of its recommendations.

It begins with total revenue: USD 67,500 over 18 months for the sample vintage clothing boutique. Product categories follow, ranked by revenue and share: vintage leather jackets (USD 18,200 / 27%), 90s band tees (USD 12,400 / 18%), high-waisted denim (USD 9,800 / 14%) and the slowest seller, vintage hats (USD 2,100 / 3%). Last come month-over-month trends, with band tees growing 12% for 3 months and vintage accessories declining 8%. The recommendations that follow cite these figures, so she can trace the advice back to the sales.